One work item of the Model Context Protocol (MCP) Inspector V2 Working Group depended on another group's delivery: in the charter adopted on 2026-04-11 its status was Blocked, gated by the TypeScript SDK Working Group. The item concerns Inspector Core, the shared code used by the Inspector front-ends, and it can proceed once the new SDK is available. That item is the adoption of MCP TypeScript SDK V2.